**The Zoom Marketplace API inventory in the Zoom plugin**

Anthropic's knowledge-work-plugins repository on GitHub has a partner-built folder, and in it sits the Zoom plugin, a Claude plugin for planning, building and debugging Zoom integrations. Among the reference files of its REST API skill is `marketplace-apps.md`, an endpoint inventory for the Zoom Marketplace API. An endpoint inventory is a catalog of HTTP methods and paths, each paired with a short summary and an operation ID.

The file mirrors the official Zoom API Hub OpenAPI document for Marketplace, published at https://developers.zoom.us/api-hub/marketplace/methods/endpoints.json, and its methods and paths are generated from that document's `paths` object. The base URL for the listed paths is `https://api.zoom.us/v2`.

By the file's own count, the Marketplace API has 27 endpoint operations spread over 19 path templates. Three tags group them. App is by far the largest with 23 operations, Manifest has 3, and Apps has 1.

Two notes set the limits of the inventory. The first concerns purpose: the file is meant for endpoint discovery and inventory, while the skill's `examples/` folder is meant for orchestration patterns. The examples are not to be treated as the canonical source of path names. The second concerns OAuth scopes, the named permissions that an operation requires. Zoom defines scope names per operation, and those names are frequently granular, so the file tells developers to look up the exact scopes on the API Hub page for each operation before implementing it.